The percent-of-bill format for a Claude API savings ceiling confines dollars to a parenthetical of the form "(~ $Y at your reported $X/mo)". It applies when the data is app-side `usage` logs or a bill total that the user reported. In this format the percentage is the claim being made. The dollar amount is nothing more than arithmetic: the percentage applied to the monthly figure the user supplied.